**Q: A plugin I'm looking at for Claude Code mentions "monitors." I've never heard of these. Do they only run when I ask for them?**

No, Claude Code starts them on its own. A plugin's monitors are shell commands that run in the background, and Claude Code launches them at one of these moments: when the session starts, when you reload plugins, or the first time a named skill runs. Monitors have your full user permissions, and Claude Code runs them outside the sandbox. Permission rules and the sandbox apply to Claude's tool calls, so they don't cover a monitor. Find out what a plugin's monitors run before you install that plugin.